**`session.start` as the place for `$.agent.register`**

`session.start` is a Claude Code mod hook that runs again in each fresh copy of the mod's hooks module after a reload. A `$.agent.register` call made there therefore registers the agent from the copy that stays loaded. A call from code still running in an old copy, such as a hook that hadn't returned when the mod reloaded, is refused, and the agent isn't registered.